**A header dropped between the refusal and the retry**

An HTTP wrapper that rebuilds headers for the second call can leave out a beta by accident. If that second call is a fallback credit retry on Claude Platform and it carries the refusal's credit token as an object, the API turns it down, because only the string form is accepted when the beta is absent. Restoring `fallback-credit-2026-07-01` makes the object acceptable, and switching to a string token is the alternative. Fallback credit itself is a beta feature. The symptom to look for is a 400 `invalid_request_error` whose message is `fallback_credit_token: Input should be a valid string`.